For Claude Platform on AWS, the Files API is supported through two APIs. The first is the Messages API, where an uploaded file is cited by its `file_id` in a `document`, `image` or `container_upload` block. The second is Managed Agents, where uploads are mounted read-only under `/mnt/session/uploads` or cited in a `user.message` event. Each of the two has the status Available, and each covers all models.